**Six email patterns in the inbox-manager reply-drafting reference**

The reply-drafting reference of the inbox-manager skill, in Anthropic's Small Business plugin, gives Claude patterns for six email types: a routine question, scheduling, a promise coming due, an unhappy customer, something that can't be answered, and declining. A routine question is answered and closed with no preamble. A promise coming due is acknowledged by name instead of being treated as a fresh conversation, as in the reference's example:

```
Hi Tom,
Said Wednesday and here it is. Numbers attached.
Thanks, Ray
```